**The side effect of `user.interrupt` on workflow runs at the cap**

`user.interrupt` looks inert when all threads of a Claude Managed Agents (beta) session are paused at the budget cap. The platform accepts it, no thread is stopped since none is running, and the event list omits it. It is not harmless, however, if the session has open workflow runs: it can pause them, just as an interrupt at any other moment can. Runs paused that way don't resume when the budget is changed or removed.